**An archive signed by a retired key**

Suppose you stored a checkpoint of the Access Transparency transparency log (beta) last year, and Anthropic has since carried out a planned signing-key rotation. Your archive has not lost its value, as earlier keys remain in the verifier key set and the old signature can still be checked against them. What changes is how you hand the file to `axt-verify`. `--from` is the usual flag for an archived checkpoint, but one signed by a rotated-out key goes in through `--from-trusted`.